Suppose a developer runs many agent sessions and wants to see only those in a certain status, then only the events of one type or those selected by creation time. Status, type, and creation time all became usable as filters on May 6, 2026: status for sessions, and the other two for events. These were the additional filtering and sorting options added to Claude Managed Agents, the managed agent harness that Anthropic had launched in beta in April 2026.